**Personal account** and **Work or school account** are the two sign-in options for Claude's Microsoft 365 connector, and each one accepts only the kind of account it names. A personal Microsoft account, such as an Outlook.com or Hotmail account, goes through **Personal account**, while an organization's account goes through **Work or school account**. When sign-in fails, confirm that the option you picked matches the account you're using. Personal accounts can be connected on Free, Pro, Max, and Ultra plans only.